Releasing or rejecting a paused tool call in Claude Managed Agents (beta) takes a real decision, made by a person or by a rule in your TypeScript code. Blanket approval is not an acceptable rule, and with no one supervising the run the reply is `deny`. Once your own `approve(event)` function has decided, report the outcome along with the paused event's ID:

```typescript
{ type: "user.tool_confirmation", tool_use_id: event.id, result: (await approve(event)) ? "allow" : "deny" }
```

This object, sent with `client.beta.sessions.events.send`, is the `user.tool_confirmation` event.